An hour or two is enough, at Spotify, for an employee to go from describing an idea to having a working prototype built by Claude. One Spotify leader said his own way of working had completely changed: he no longer used an IDE (integrated development environment), a shift unlike any he had seen in 30 years of this type of work. He is Niklas Gustavsson, Chief Architect and VP of Engineering, speaking on the claude.com series Office Hours with Boris Cherny.